Making frontier AI more practical for enterprise use was the aim of new security and privacy capabilities described in an Anthropic article dated December 18, 2026. The article, an interview with Salesforce's President and Chief Trust and Infrastructure Officer Meir Amiel, said the security teams of Anthropic and Salesforce had collaborated closely on that work. It also disclosed a financial tie between the two sides, noting that Anthropic counts Salesforce Ventures among its investors.